A junior equity analyst loses hours on each valuation, copying metrics from several providers, applying the same method every time and formatting the result to meet compliance standards. She wonders whether anyone has already packaged this work for an AI.

Anthropic released a set of pre-built skills for common financial workflows, including comparable company analysis, a standard valuation method. A skill is a set of instructions that teaches Claude how to carry out a workflow. In its December 2025 article on skills and MCP servers, Anthropic calls this work repetitive, error-prone and "exactly the kind of workflow that benefits from skills and MCP working together." MCP (Model Context Protocol) servers provide access to the data sources. The comparable company analysis skill automates the valuation workflow by pulling data from multiple sources, applying consistent methodology and formatting outputs to specific standards.